**Scenario cards: four requests about Claude models in Microsoft Foundry**

Cover each answer and decide before reading it. Claude deployments in Microsoft Foundry use one of two hosting options, Hosted on Azure or Hosted on Anthropic.

**Card 1.** "Deploy Claude Opus 5.6 for me. Is there anything to look at first?"

*Answer:* Yes. Check the data retention requirement for Claude Opus 5.6 (`claude-opus-5-6`) before deploying it. Also know that its sole hosting option is Hosted on Anthropic.

**Card 2.** "I want inference to stay within the United States. Can I use the model from Card 1?"

*Answer:* No. The deployment type that keeps inference in the United States is US Data Zone Standard, and you get it by selecting **Data Zone** as the **Region scope** of a deployment hosted on Azure. Claude Opus 5.6 has no Azure hosting, so pick a model hosted on Azure. The same advice applies to anyone who needs Azure hosting without Data Zone.

**Card 3.** "This model supports both hosting options, but the catalog lists it once. How do I choose?"

*Answer:* In the new Foundry portal, select **Deploy** > **Custom settings** on the model card, then open the **Model version** dropdown and choose the version labeled with the hosting option you want. **Default settings** makes the choice for you, and for a model with both options the result is Hosted on Azure.

**Card 4.** "I'm calling a Claude Mythos model. Which credential do I use?"

*Answer:* A Microsoft Entra ID token. Foundry supports API keys and Entra ID tokens for Claude, and Claude Mythos models should use the tokens. The endpoint format is the same under both methods: `https://{resource}.services.ai.azure.com/anthropic/v1/*`, where `{resource}` is the name of your Foundry resource.